**I set `settingSources` myself in the Claude Agent SDK and some skills vanished. Why?**

The SDK discovers Agent Skills through its filesystem setting sources, so an explicit list that omits a source drops the skills that come with it. Two values matter here. Including `'project'` keeps project skills, plus skills in directories added through `additionalDirectories` (TypeScript) or `add_dirs` (Python). Including `'user'` keeps your personal skills from `~/.claude/skills/`.

To keep both in TypeScript:

```typescript
const options = { settingSources: ["user", "project"] };
```

In Python, the option is `setting_sources=["user", "project"]`. If what you really want is to load skills from one specific path, the `plugins` option is the alternative for that.